How does a VPC, meaning a virtual private cloud in a customer's AWS environment, get a connection to the Claude Platform on AWS endpoint? The platform, which Anthropic operates and which serves the Claude API through an AWS account, supports an AWS networking service for this connection. The service is AWS PrivateLink.